**Session has been sitting on a pending approval since Friday. Will it give up by itself?**

It won't. A paused session in Claude Managed Agents (beta) waits indefinitely. To run sessions with nobody watching, you need a client that either answers paused tool calls or interrupts the session. An alert on idle sessions is also recommended when tools use the `auto` policy, which can pause a call for approval.

Async tools change the effect of a pause: in a session that uses them, a call waiting for approval does not stop the agent's other work.

Don't solve the wait by approving everything. A client that allows every call without showing it to a person is the same as `always_allow`.